**Three releases of Claude Fable: what stayed and what moved**

Claude Fable 5 set an API surface that its successors on the Claude API inherited: thinking is always on, prefill (writing the start of the assistant's reply) and sampling parameters are unsupported, a `refusal` stop reason can occur, and the cache minimum is 512 tokens. Claude Fable 5.1 and Claude Fable 5.2 keep the same tokenizer and offer 1M context with 128K max output.

Claude Fable 5.1 (`claude-fable-5-1`) improved on Claude Fable 5 in long-running agentic coding, knowledge work with documents, spreadsheets and slides, multistep research, vision, long-context retrieval and computer use. It introduced per-message `effort`, turn-scoped `clear_at` system messages, `thinking.display: "updates"` progress updates and content provenance. It also made three breaking changes. Forcing a tool call with `tool_choice` `any` or `tool` returns a 400. Among other models, only Claude Mythos 5.1, Claude Fable 5.2 and Claude Mythos 5.2 read its thinking blocks, and the rest drop them. Editing earlier turns invalidates thinking blocks.

The per-token price held at $10 input and $50 output per million tokens (MTok), with batch at $5/$25, while cache reads fell to $0.25/MTok (0.025x), a quarter of Claude Fable 5's rate.

Claude Fable 5.2 (`claude-fable-5-2`) carries the Claude Fable 5.1 surface forward, forced `tool_choice` 400 included, with effort defaulting to `high`, and adds breaking changes of its own. It is cheaper: $8 input, $40 output, $4/$20 in batch, $0.20 for cache reads (again 0.025x), $10 for 5-minute cache writes and $16 for 1-hour cache writes, all per MTok. Claude Fable 5.1 remains served and selectable by id, but `claude-fable-5-2` is preferred for new work.